Confirming that an agent can reach all its tools and finish a case in production is the aim of the smoke test Anthropic's forward deployed engineers recommend after promoting a stack. Beforehand, the build team moves the runtime, containers and MCP servers (which connect the agent to company systems) out of test, switches tools to live systems of record and production credentials, links surrounding systems, builds the trigger, ships the UI, and applies the agreed identity, access controls and entitlements. This work starts after the agent passes on its golden dataset of real cases and forms step 09 of their playbook.